**Q: A patient came in only to have sutures taken out. I think the Z-code should go first on the claim. Is that how icd10-cm-skill handles it?**

Yes. Anthropic's icd10-cm-skill, in the Claude for Healthcare plugin, says that when an outpatient visit is itself for aftercare, screening or follow-up, the Z-code is the first-listed diagnosis. Suture removal (Z48.02) is one of its own examples, along with orthopedic aftercare or hardware removal (Z47.x) and a scheduled wellness exam (Z00.0x).

The wellness-exam codes carry a limit. Z00.0x belongs on the claim only when the encounter is an actual scheduled physical. On a problem-focused visit, the skill leaves those codes off.